**Updating both storage references in one request**

A workspace can name its old Amazon S3 bucket in more than one place, so a programmatic move should update them together. In Enterprise Frontier Safeguards (EFS), a Claude Platform beta, the new bucket first has to be registered and then activated through the Admin API. Its ID then goes into the attach request for each workspace. Where `transcripts_storage` still refers to the bucket you are leaving, include that field with the new bucket's ID in the attach request itself.